Fast mode, limited to Opus 5.5, Opus 5 and Opus 4.8, is requested by setting `speed` to `"fast"`. That setting sits beside `effort` (`low`, `medium`, `high`, `xhigh`, `max`) and `inference_geo` (`"us"` or `"global"`) as options in an object like `{"id":"claude-opus-5-5", …}`. A plain string like `"claude-opus-5-5"` is also accepted, and what comes back in the response is an object with defaults filled in: the model's own default `effort` and `speed: standard`. Both forms are values for the `model` field of an agent in Claude Managed Agents, which takes models from the Claude 4.5 family onward.